`api-connector-selection` is a skill within API Connections - Automations.app, the Claude marketplace plugin made by Automations.app. For a business reporting use case, it compares authorized APIs and builds a connector decision matrix. The matrix covers five criteria, which are access, resources, freshness, quotas and data-sharing rights.